A support widget built on the Claude API asks for a streamed thinking summary, the condensed account of how Claude reasoned, and its summary panel stays blank at first. If the model is `claude-opus-5-6` (Claude Opus 5.6) or `claude-sonnet-5-6` (Claude Sonnet 5.6), that wait is expected, because these two models send the summary after reasoning finishes. The feature for displaying status in the meantime is called thinking titles.